Billing tickets were the only place where errors survived in the strongest version of an insurance support ticket classifier built on Claude. Recall for Billing Inquiries stood at 0.67, and precision for Billing Disputes at 0.82, while the other eight of ten categories were perfect on both measures across 68 test tickets. That version combined retrieval-augmented generation (RAG, similar labeled tickets added as examples) with chain-of-thought reasoning before the answer. It is the `rag_chain_of_thought_classify` function in the Claude Cookbook's "Classification with Claude" guide, published May 19, 2024, whose Python code sets the model to `claude-haiku-5-5`.